**Choosing Claude Opus 5.5 as the LlamaIndex language model**

A LlamaIndex query router needs a language model, and the Claude Cookbook's Python notebook on `RouterQueryEngine` (published March 1, 2024) picks Anthropic's Claude Opus 5.5 for that role. The model ID for Claude Opus 5.5 is `claude-opus-5-5`. That string goes into the `model` parameter of the `Anthropic` class, whose import path is `llama_index.llms.anthropic`:

```python
from llama_index.llms.anthropic import Anthropic

llm = Anthropic(model="claude-opus-5-5")
```